# Decision guide: can `toolPolicy` remove the prompt for a GitHub write tool in Claude Desktop?

Claude Desktop's GitHub connector is a `managedMcpServers` entry with `server: "github"`. Its `toolPolicy` can allow or block tools, but two releases limited what allowing achieves. The answer depends on the tool and on the release.

| Tool | Release that set the rule | Can `toolPolicy` allow it without a prompt? |
| - | - | - |
| `issue_write`, `label_write` | v3.6556.1 (2026-10-22) | Yes, by exact name or `"*"` |
| `actions_run_trigger` | v3.6556.1 (2026-10-22) | No |
| `pull_request_review_write` | v3.6556.1, then v4.29.0 (2026-10-27) | Yes in v3.6556.1, no from v4.29.0 |
| New tools in github-mcp-server v2.0.2 that make changes | v4.29.0 (2026-10-27) | Yes, by name or `"*"` |

**If the goal is fewer prompts:** v3.6556.1 made nine more write tools ask before every call, `issue_write`, `pull_request_review_write` and `label_write` among them. A `toolPolicy` key with the tool's exact name, or `"*"`, could still allow them. Version 4.29.0 updated the connector to github-mcp-server v2.0.2 and treated its new change-making tools the same way.

**If the work needs pull request reviews with no prompt:** `toolPolicy` cannot provide that from v4.29.0. That release made `pull_request_review_write` ask before every call whatever the policy says, and refused the tool where Claude can show no prompt.

**If the goal is to forbid a tool:** `toolPolicy` can still block both `actions_run_trigger` and `pull_request_review_write`.

**If the trouble is a slow tool call:** `toolPolicy` is the wrong setting. Version 4.29.0 added `toolTimeoutSec` for local and remote `managedMcpServers` entries. It takes 5 to 3,600 seconds, sets how long Claude waits for one tool call to that server, and replaces `mcpToolTimeoutSec` for that server.